A first answer from Claude does not have to be the last step. Sending that answer back inside a new prompt, with a request to verify what it says or to expand on it, can bring inconsistencies to light and get them corrected. A draft review of an acquisition report could go through such a round before anyone relies on it. The practice is named iterative refinement, an advanced technique against hallucinations (wrong or context-contradicting statements). Critical information still has to be validated afterward.